An object that enters a Slack GIF from beyond the frame's edge can finish its move in two ways: settling smoothly at the target location, or overshooting it. The smooth stop uses `easing='ease_out'` and the overshoot uses `easing='back_out'`, each passed to the easing function `interpolate()`:

```python
from core.easing import interpolate

y = interpolate(start=0, end=400, t=t, easing='back_out')
```

Anthropic's slack-gif-creator skill in the anthropics/skills repository calls this kind of movement a slide.